Greptile, a company whose AI agents review pull requests with full codebase context, is described by two monthly figures in Anthropic's customer case study. The first is 1 million issues caught per month. The second is the volume of code reviewed, which the case study put at over a billion lines each month. Greptile's review agent is built on the Claude Agent SDK.